Seating 140 wedding guests around feuds, plus-ones and table sizes is the hardest job in an event-planning app. Its developer wants Claude Opus 5.6 to reason deeply about it, and wants to read a summary of that reasoning.

One Claude API request covers both. Adaptive thinking lets the model reason before answering without a token budget, `display` makes the thinking text visible, and `output_config.effort` sets depth. In the Python SDK:

```python
response = client.messages.create(
    model="claude-opus-5-6",
    max_tokens=16000,
    thinking={"type": "adaptive", "display": "summarized"},
    output_config={"effort": "high"},
    messages=[{"role": "user", "content": "Seat these guests at 14 tables: ..."}]
)
```

`effort` sits inside `output_config`, not `thinking`, and takes `low`, `medium`, `high`, `xhigh` or `max`. Claude Opus 5.6 defaults to `medium`, so `high` must be requested. Its display default is omitted, which leaves thinking text empty unless `summarized` is sent.